Anthropic's guide "Building Effective AI Agents" draws a line between agents and traditional workflows. In a traditional workflow, predefined code paths orchestrate the AI interactions. Agents, by contrast, maintain dynamic control over their decision-making processes, and the guide says they adapt based on environmental feedback and intermediate results.